**Q: We're designing our own video interface from scratch, not embedding Zoom's meeting experience. I take it that means the Video SDK and not the Meeting SDK?**

That matches the guidance in the partner-built Zoom plugin in Anthropic's knowledge-work-plugins repository. Its Meeting SDK preflight runbook includes an "SDK Selection Guardrail" with two rules. Use the Zoom Meeting SDK when embedding Zoom meeting experiences. Use the Zoom Video SDK when building a fully custom video UX.

A product whose video interface is entirely its own design falls under the second rule. A team that wanted a Zoom meeting experience embedded in its app would fall under the first and use the Meeting SDK.